`metadata` is an optional parameter of the Claude API's `POST /v1/user_profiles` endpoint that attaches free-form key-value data to the new user profile. It is a map of strings with three size limits: at most 16 keys, up to 64 characters per key and up to 512 characters per value. Every value must be a non-empty string.

```json
{ "metadata": { "plan": "team", "channel": "mobile" } }
```